**Annotated change: one added line in a Python request to Claude Opus 5.6**

A step-by-step tutoring app shows the learner each tool result before the next step, so its team wants no more than one tool call in any Claude API response. Their original request had no `tool_choice` argument. Parallel tool use, in which one response carries several tool calls, was therefore active: it is on by default, and Claude 4 and later models use it when multiple tools would help a request.

The revised request in the Python SDK:

```python
client = Anthropic()

response = client.messages.create(
    model="claude-opus-5-6",
    max_tokens=1024,
    tools=[
        {
            "name": "get_time",
            "description": "Get the current time in a given timezone",
            "input_schema": {
                "type": "object",
                "properties": {"timezone": {"type": "string"}},
                "required": ["timezone"],
            },
        }
    ],
    tool_choice={"type": "auto", "disable_parallel_tool_use": True},  # added
    messages=[
        {"role": "user", "content": "What time is it in Tokyo and in New York?"}
    ],
)
print(response.content)
```

*Note 1, what stayed.* The `tools` list and the `messages` list are the same as in a standard tool use request. The `tool_choice` line is the whole change.

*Note 2, nesting.* The flag sits next to `type`, within `tool_choice`. In JSON the object reads `{"type": "auto", "disable_parallel_tool_use": true}`. The field is not a top-level request parameter, so it does not go beside `model` or `max_tokens`.

*Note 3, outcome.* With type `auto`, Claude calls at most one tool per response, and the code must still handle a reply made of plain text only.

*Note 4, other languages.* If this service is rewritten, the field's name changes form. Java and PHP use `disableParallelToolUse`, while C# and Go use `DisableParallelToolUse`.